A completed step or a newly started step is what justifies a progress message during a Westlaw Deep Research run. When a status check brings nothing new, Claude is instructed not to update the user and not to repeat a status already given. The messages it does send should read as a plain-language narration of the research process. These instructions for the polling stage belong to `cocounsel-legal:deep-research`, the Westlaw Deep Research skill in the CoCounsel Legal plugin of the anthropics/claude-for-legal repository.